A reduction of more than 70% in reporting time, together with gains upwards of 50% in north star key performance indicators, is what early customers saw from a set of AI analytics agents built on Claude. Anthropic reports both figures in its case study of Triple Whale, the small North American ecommerce company that builds the agents for brands.